A subagent, in a Claude API agent design, is a nested loop that handles a self-contained bulky step. It absorbs its own heavy tool results and hands back one line to the parent loop, and it can optionally run on a cheaper model. Skip it when the deciding model needs the intermediate context to judge well. A subagent also starts a fresh prefix, so it shares no prompt cache with the parent.